**Q: We push Claude Code policy through the Windows registry and Mac plists. Can I leave the parent-settings locks in the managed settings file only?**

Put them in both places. By default, an OS policy such as an HKLM registry policy or a managed-preferences plist replaces the managed settings file for most keys, so values that live only in the file can be passed over. Copy the entire snippet into the OS policy as well as the file: the `parentSettingsBehavior: "merge"` opt-in that lets host apps supply settings to Claude Code, the five `allowManaged*Only` locks, and their allowlists. The file remains useful as a fallback, since on Windows Claude Code can use it when the registry can't be read.